**What changed in Claude Code's Vertex and Bedrock setup commands in 2.1.111?**

Both `/setup-vertex` and `/setup-bedrock` received the same three improvements in Claude Code 2.1.111:

1. They show the actual `settings.json` path when the `CLAUDE_CONFIG_DIR` environment variable is set.
2. On a re-run, they seed the model candidates from your existing pins, so models you pinned earlier feed into the choices.
3. They offer a "with 1M context" option, though only for supported models.